**Where a setting goes in self-hosted Claude Managed Agents**

To place a setting correctly in self-hosted Claude Managed Agents, decide first whether it's a server setting or a Kubernetes chart value. For a server setting on Docker Compose, edit `compose.config.yaml`. For the same setting on Kubernetes, open the server values file and nest it under `server.config`. A chart value, which is what an upgrade item marked Kubernetes refers to, must sit outside that `server.config` key.